**Do I have to paste my setup script into the cloud environment settings every time? And where do I see what it printed?**

Pasting isn't the only way. The Claude Code 2.1.310 release (October 23, 2026) added a Choose file button for cloud sessions, which loads a cloud environment's setup script from a file. For the output, look at the checklist that appears when a cloud session starts. That release improved the session start checklist to show the setup script's output in a scrolling box, so you can scroll through what the script printed there.